At the end of a long editing day, a podcast producer has a dozen tracked tasks that all need updating, plus a new episode task that should be broken into recording, editing, show notes and artwork. Having her AI assistant make each change separately looks like a long string of calls.

Batch operations in Saga — Project Tracker for AI Agents shorten that. The Claude marketplace plugin can create multiple subtasks in one call, and it can update multiple tasks in one call. Among its tools is one named for the second job:

```
task_batch_update
```

It sits alongside `task_update` in the tool list. For the producer, the dozen tasks can be updated together in a single call, and the four steps of the new episode can be created as subtasks together in another.